Different data relationships suit different chart forms. Flows and processes are drawn as Sankey diagrams, geographic data as choropleth maps, and matrices of relationships as heatmaps. A scatter plot serves the correlation between two variables, while comparing two variables over time takes either a dual-axis line or grouped bars. For a distribution of values, the options are a histogram and a box plot. These recommendations appear in the chart-selection guide of create-viz, a skill in the Data Analyst plugin from Anthropic's knowledge-work-plugins repository.